A developer building an MCP server for a library catalog has been emailing client authors the address of his login service. He has also started hand-writing a JSON route so that clients can discover it themselves.

The MCP TypeScript SDK already provides that route. `mcpAuthMetadataRouter`, from `@modelcontextprotocol/express`, serves the Protected Resource Metadata (PRM) document, which tells clients the authorization servers and supported scopes. In the example for protocol version 2026-07-28 it is mounted like this:

```typescript
app.use(
  mcpAuthMetadataRouter({
    oauthMetadata,
    resourceServerUrl: MCP_SERVER_URL,
    scopesSupported: ["mcp:tools"],
  }),
);
```

Here `oauthMetadata` is the metadata fetched from the authorization server, and `MCP_SERVER_URL` is `new URL("http://localhost:3000/mcp")`. The PRM document then appears at `/.well-known/oauth-protected-resource/mcp`. The router also mirrors the authorization server metadata, which helps older clients that look for it on the MCP server.